# Worked example: reading a `BetaExternalKey` response from the Claude API

The beta Get External Key endpoint of the Claude API returns a `BetaExternalKey`, a CMEK (customer-managed encryption key) external key config that belongs to the caller's organization. Here is Anthropic's sample 200 body for a key held in AWS:

```json
{
  "id": "ekey_01SDCCSbTxrXDpWc1phhtcfK",
  "attachment": {
    "type": "attached"
  },
  "created_at": "2024-10-30T23:58:27.427722Z",
  "display_name": "prod-us-key",
  "geo": "us",
  "provider_config": {
    "kms_arn": "arn:aws:kms:us-east-1:111122223333:key/abcd1234-5678-90ab-cdef-000011112222",
    "type": "aws",
    "region": "us-east-1",
    "role_arn": "arn:aws:iam::111122223333:role/anthropic-cmek"
  },
  "type": "external_key",
  "updated_at": "2024-10-30T23:58:27.427722Z",
  "user_profile_id": "uprof_01SDCCSbTxrXDpWc1phhtcfK"
}
```

**Question 1: how many fields are called `type`?** Three, at different depths. The top-level one is `"external_key"`, `attachment.type` is `"attached"`, and `provider_config.type` is `"aws"`. Note that `attachment` is an object, so code has to read one level down to reach the string.

**Question 2: where is the AWS key identified?** Inside `provider_config`. The `kms_arn` is the ARN (Amazon Resource Name) of the AWS KMS key, `region` is `"us-east-1"`, and `role_arn` is an IAM role ARN that ends in `role/anthropic-cmek`.

**Question 3: are `geo` and `region` the same field?** No. The `geo` field sits at the top level with the value `"us"`, and `region` is nested in the provider settings.

**Question 4: what labels the config?** It has an `id` with the `ekey_` prefix and a `display_name`, here `"prod-us-key"`. The separate `user_profile_id` has the `uprof_` prefix.

**Question 5: what remains?** Two timestamps, `created_at` and `updated_at`, complete the nine top-level fields. They hold the same value in this sample.